`isolatePeerMachines` is tied to one of Claude Code's cross-session messaging safeguards: an approval prompt for messages to your sessions beyond the current machine. That prompt still appears in `bypassPermissions` mode, even though the mode disables most other permission prompts and safety checks. It also still appears in interactive terminal plan-mode sessions where bypass permissions are available.